**Restricting where Claude Code HTTP hooks can point**

With default settings, an HTTP hook in Claude Code may target any URL. To narrow that, list the permitted URL patterns in an array, using `*` as a wildcard: `https://hooks.example.com/*` matches anything under that address, and `http://localhost:*` matches any `http://localhost` URL. The array belongs to the `allowedHttpHookUrls` key, and a hook covered by the list runs only when its URL matches a pattern. Organization-deployed hooks are covered through managed settings, other hooks through any settings file.

```json
{ "allowedHttpHookUrls": ["https://hooks.example.com/*", "http://localhost:*"] }
```